Country > state > city is an example of a hierarchy, a set of columns that forms a natural drill-down path. Hierarchies are one pattern to seek once each column has been profiled on its own. The search also covers ID columns that might be foreign keys to other tables, numeric columns that move together, columns apparently computed from others, and columns that repeat identical or near-identical information. This is the "Discover Relationships and Patterns" step of `/explore-data`, a skill in Anthropic's data plugin (anthropics/knowledge-work-plugins).